**Stopping real users from hitting a broken sign-up**

Once the sign-up dialog box is on for your Claude connector listing, it can't be limited to testers, so a bug that you find in your own listing test can affect your users too. The step to take is a request to Anthropic support: have them turn off the **Continue with Claude** dialog box while you repair the problem. Allow roughly 2 hours for that to take effect. Signing in with Claude, including this connector flow, is in beta.